**Swapping a hand-rolled polling loop for the SDK's**

A library consortium's developer wrote a Python `while True` loop to fetch jobs for a catalog-cleanup agent and is tired of maintaining it. The Python SDK ships an always-on worker for self-hosted Claude Managed Agents (beta): `EnvironmentWorker`, imported from `anthropic.lib.environments`. It polls the queue continuously and authenticates with the environment key, which is passed both as the client's `auth_token` and to the worker.

```python
import asyncio
import os
from anthropic import AsyncAnthropic
from anthropic.lib.environments import EnvironmentWorker


async def main() -> None:
    environment_key = os.environ["ANTHROPIC_ENVIRONMENT_KEY"]
    environment_id = os.environ["ANTHROPIC_ENVIRONMENT_ID"]
    async with AsyncAnthropic(auth_token=environment_key) as client:
        worker = EnvironmentWorker(
            client,
            environment_id=environment_id,
            environment_key=environment_key,
            workdir="/workspace",
        )
        task = asyncio.create_task(worker.run())
        await task


asyncio.run(main())
```

Both environment variables must be set, and `/workspace` must exist and be writable before launch. Keeping the `task` handle matters, because canceling it is the graceful way to stop the worker.